Status `200` or `202` on a `request completed` line, in the `mcp-proxy` log of an install you are keeping, is the signal to wait for before stopping another install of a Claude Enterprise MCP tunnel. To produce it, have an organization member click **Connect** on the connector in claude.ai connector settings and request one of its tools from Claude, as many times as needed. This is the test of a remaining install, which you omit only when every install is already failing calls.